A travel-booking assistant has an airline as a customer, and the airline keeps Claude safety data in its own bucket. The airline's reviewer is away for two weeks, and its team asks the assistant's developer what to do if something needs an answer during that time.

Under Enterprise Frontier Safeguards (EFS) on Claude Platform, a Safety Case comes with a 7-day response period. A customer with their own bucket who needs longer tells the company that serves them, and does so before those 7 days end. The airline therefore contacts the travel-assistant company ahead of the deadline.

The airline needs someone watching for this. Anthropic doesn't notify it of a Safety Case, so it relies on alerts for new files, and the travel-assistant company can't submit the response for it.